No part of Claude Managed Agents qualifies as HIPAA eligible, because the ineligibility covers all of its sub-features. It therefore includes the research preview capability that takes a memory store plus 1 to 100 past sessions and returns a deduplicated, reorganized output store. That capability goes by the name dreams, and its data handling status lists HIPAA as not eligible.